Lucas keeps a spreadsheet of sample requests for his Claude Code plugin, which drafts release notes. A second column describes what a good answer contains. He would like these tests to live with the plugin in a form a tool can run.

For `claude plugin eval` (Claude Code v2.1.269 or later), a plugin's eval suite lives in a directory called `evals/` inside the plugin. Each test case gets its own subdirectory there, holding a prompt and one or more graders. The prompt is something a person using the plugin might type, such as a request one of its skills should handle. A grader is a pass/fail check on what Claude produced.

Each spreadsheet row thus becomes a subdirectory under `evals/`: the request is the prompt and the expectations become graders. `claude plugin eval init` can write these files for him.